An administrator made Claude Desktop ask before every tool of the company's ticketing server. Support agents now complain about approving the same lookup tool all day.

The fix is in `toolPolicy`, which sets values such as `allow` or `ask` for tools in a `managedMcpServers` entry (an MCP server that the organization manages). Claude Desktop v18.57950.1 (2026-12-08) changed it so that, in Chat and Cowork, `allow` for a tool's exact name took priority over a wildcard `ask`, such as `"*"`. The administrator keeps `ask` on `"*"` and adds `allow` under the lookup tool's exact name.

The built-in Microsoft 365 connector has a condition of its own. An `allow` that names a tool for sending mail, changing events or posting in Teams counts if it comes from device management or the Admin Console.